**Turning off Claude Code's bundled skills for a single session**

To run one Claude Code session without bundled skills, you don't need to edit a settings file, because an environment variable handles it. "Off" always wins between that variable and the `disableBundledSkills` setting: once either has disabled bundled skills, the other has no way to re-enable them. The variable is named `CLAUDE_CODE_DISABLE_BUNDLED_SKILLS`, and the value that disables the skills is `1`.

```
CLAUDE_CODE_DISABLE_BUNDLED_SKILLS=1
```